**GPLv3 section 6(b): the written offer**

Section 6(b) of the GNU General Public License v3.0 allows conveying object code in a physical product accompanied by a written offer. The offer must be valid for at least three years and for as long as spare parts or customer support are offered for that product model. It promises anyone who possesses the object code either the Corresponding Source (the code needed to generate, install, run and modify the work) on a durable physical medium for no more than the reasonable cost of conveying it, or access to copy it from a network server at no charge. The anthropics/skills repository reproduces this license for FFmpeg 7.0.2.